**Spend cap before a Linked billing app is live**

A spend cap for your app is a required part of approval until the app is live. In Linked billing, a beta feature of Claude Platform OAuth, the person who approves the link normally signs in to Claude if needed, selects the organization, and approves. While the app isn't live yet, that same person must also set the spend cap. During this period, only people on the app's **Test users** list can link it.